**Accuracy held steady while billed input fell**

On a project-management agent benchmark with 75 tools, billed input tokens dropped by roughly 38 percent and task accuracy did not move, according to Anthropic's internal evaluation on a production Claude model. Across production Claude API traffic, typical token savings run from 20 to 40 percent when `tools` contains 10 to 49 definitions. Both results come from enabling programmatic tool calling, where Claude invokes tools from code (`code_execution_20260120` or later). A given application may land elsewhere, because the saving depends on how its workload is shaped.